**Access routes in Anthropic's life sciences guide**

Anthropic's Enterprise AI Transformation Guide for Life Sciences names three ways for life sciences organizations to access Claude: Claude for Microsoft 365, Claude Cowork and Claude Code. Claude Code also gets a recommendation of its own. The guide suggests exploring it to accelerate scientific and regulatory engineering workflows. Both pointers appear among the next steps that close the guide.